**Questions from a developer moving to the Claude Agent SDK from an in-process SDK**

*Can I create the agent inside my web server, as I did before?*

That model belongs to in-process SDKs such as Google ADK and the OpenAI Agents SDK, where an agent is an object living in the server. With the Claude Agent SDK for Python, the agent is a process of its own.

*What does that change?*

Isolation gets easy: each container is a single blast radius. Hosting gets harder, because it is a distributed-systems problem and not a pip install problem.

*Do I have to build all the machinery myself?*

It depends on the host. The Claude Cookbook notebook "Hosting your agent" (May 22, 2026) names four hosting jobs: spawn, route, lifecycle and persist. On plain Docker you perform all four by hand. Modal takes spawn and lifecycle off your hands. Kubernetes, paired with a small gateway, takes on all four.

*When is Modal the right host?*

Modal, the notebook's second tier, is managed serverless hosting. Pick it when you want a URL and scale-to-zero and do not want to manage infrastructure.

*And Kubernetes?*

The third tier runs on your own cluster. It is meant for multi-tenant deployments, regulated environments and cases that need full control.

*If I start on Docker, will I rewrite the agent when I move?*

No. The notebook deploys the same research agent on Docker, Modal and Kubernetes with identical agent code, container image and HTTP interface. The agent container never changes between tiers, so once it sits behind a stable interface the choice of host is purely a deployment decision.